**Ten of seventeen tools with one prefix**

Ten tools whose names begin with `dc_` make up the larger part of a 17-tool set on the Claude Marketplace. Two of the names start with `dc_list_`, namely `dc_list_objects` and `dc_list_fields`. Three refer to records: `dc_find_records`, `dc_create_record` and `dc_update_record`. The other five are `dc_entry`, `dc_lookup`, `dc_aggregate`, `dc_check_duplicates` and `dc_query`. All ten, along with seven unprefixed tools, belong to the Intapp Celeste connector for Claude.